**Rust SDK: where do the system prompt, thinking and effort settings go?**

All three go on the `MessageCreateParams` builder in the Anthropic Rust SDK (in beta). A system prompt is passed to `.system()`. Adaptive thinking is requested by giving `.thinking()` a `ThinkingConfigAdaptive`. Effort is nested one level deeper: set it on an `OutputConfig`, then pass that to `.output_config()`.

```rust
let question = MessageParam::user("Hello, Claude");
let params = MessageCreateParams::builder()
    .model(Model::ClaudeOpus5_6)
    .max_tokens(1024)
    .messages([question])
    .system("Be brief.")
    .thinking(ThinkingConfigAdaptive::new())
    .output_config(OutputConfig::new().effort(EffortLevel::High))
    .build();
let message = client.messages().create(params).await?;
```

This request to Claude Opus 5.6 (`Model::ClaudeOpus5_6`) sets the effort level with `EffortLevel::High`. `client` is an Anthropic client, such as one from `Client::from_env()?`.